A driving school chain planned to explain rejected claude.ai attachments with a weekly email to instructors. The developer would prefer that the explanation appear at the moment of rejection.

File checks, in beta for Claude Enterprise, support that. When the organization's AI security server denies an upload, the member usually sees the server's `deny_reason` followed by the organization's custom blocked prompt message. She can put the specific cause, such as an outdated lesson plan, in `deny_reason` and keep general guidance in the custom message.

Delivery of that wording isn't guaranteed. Some screens and older versions of the apps can show a general error or no text instead. The refused file isn't sent, and an instructor might need to remove it before the typed message can go. Both points belong in the onboarding notes for instructors.